**Can a tool result end up running as a command?**

*My package-lookup tool relays README text from a third-party registry, install commands and all. Claude calls it from a script. Should that worry me?*

It deserves a check. With programmatic tool calling on the Claude API, Claude writes code in the code execution container, and that code calls your user-defined tools. Each result reaches the execution environment as a string, and a string can carry anything, including code snippets and executable commands. The code injection risk appears when two conditions meet: the tool relays external data or user input, and the output is then interpreted or run as code. Your registry text meets the first condition, so validate it before it is used.